**A first draft that misses a criterion gets another pass**

Imagine an agent asked for a CSV with a numeric `price` column per SKU, and its first attempt falls short. In Claude Managed Agents the run can keep going without the developer writing a review loop: the harness grades the output and continues iterating until every rubric requirement is met. This behavior depends on how the session was started. It comes from kicking the session off with `user.define_outcome` plus a rubric that spells out the criteria.